Schema rejection in Claude structured outputs arrives as a 400 error from the Claude API. Two kinds of content need to come out of the JSON schema: features that structured outputs doesn't support, and any nonstandard keyword that the error names. For a schema that uses unsupported constraints, most SDK helpers can transform it.